**Which comes first on the chess analysis screen?**

Designing a chess review app, a developer sketches two areas: the recommended move, and an account of how Claude got there. The first mockup holds everything back, then reveals the move with the explanation tucked underneath, which leaves players facing a motionless board in the meantime.

Anthropic's example "Streaming thinking summaries" for the Claude API orders things the other way. A summary of Claude's thinking is displayed first, as it arrives, and the answer follows. Streaming here means that the text is shown while it comes in, not after the response is complete.

Applied to the chess app, the developer fills the explanation area progressively with the thinking summary, so that players have something to read during the wait. The recommended move, which is the answer, appears after it.